A secondhand-bookshop chain has a shelf-label tool stuck on an old Java build. Its schema class fails before any request goes out, and the developer suspects a mismatch between the SDK's rules and the API's.

The failing step is local schema validation, which the Claude Java SDK runs for structured outputs (responses that follow a JSON schema). An outdated SDK might reject a schema that the API accepts. For such compatibility issues, the check can be switched off with a second argument to `outputConfig`:

```java
import com.anthropic.core.JsonSchemaLocalValidation;

static class BookList {
    public List<String> books;
}

void main() {
    StructuredMessageCreateParams<BookList> createParams = MessageCreateParams.builder()
        .model(Model.CLAUDE_OPUS_5_6)
        .maxTokens(2048)
        .outputConfig(BookList.class, JsonSchemaLocalValidation.NO)
        .addUserMessage("Suggest novels for a staff picks shelf.")
        .build();
}
```

`JsonSchemaLocalValidation.NO` removes only the SDK's own check. The Claude API continues to validate the JSON schema on receiving the request, so the schema still has to pass there.